"Meeting SDK Triage Intake (What to Ask First)" is a reference document in the Zoom plugin, a partner-built Claude plugin kept in the anthropics/knowledge-work-plugins repository on GitHub. The file sits at `partner-built/zoom-plugin/skills/meeting-sdk/references/triage-intake.md`. It lists the questions to put to a developer who reports trouble with Zoom's Meeting SDK, and it describes itself as the fastest way to turn a vague "Meeting SDK isn't working" question into an answer.